The same piece of text takes about 30% more tokens on Claude 4.7 and later models than on earlier ones. Any comparison done per token has that difference built in, so the newer models come out looking costlier. A developer weighing an upgrade on the Claude Platform avoids the distortion by comparing the old and new model on cost per solved task.